**`tunnel_archived` (Claude Compliance API activity)**

`tunnel_archived` is one of the activity types in the paginated list returned by the Compliance API endpoint `GET /v1/compliance/activities`. It records that an MCP tunnel was archived. The `TunnelArchived` object identifies the archived tunnel through its `tunnel_id` string field and, like the other tunnel activities, includes an `actor`.